**Leadership wants two things: how Cowork adoption stacks up against Claude Code and Chat, and which tools Cowork people really use. Can one data feed cover both?**

The Claude Enterprise Analytics API (Enterprise plan only) covers both. Its org-wide summaries include Claude Cowork DAU, WAU, and MAU counts (daily, weekly, and monthly active users) next to the Chat and Claude Code figures, so you can compare adoption across products. For the second question, look at the skill and connector rankings: each entry shows how many Claude Cowork sessions invoked it. Members with the unified Claude experience are reported under "Chat and Cowork unified," and to count people you should use the overall active users figure rather than adding products together.